**Is there a way to let Claude decide for itself when a problem needs extra reasoning? I don't want to guess per request.**

Yes. The Claude API has a feature called thinking, which can help Claude with very hard tasks, and its adaptive mode hands that decision to the model. Put `thinking: {"type": "adaptive"}` in your Messages API request, and Claude determines both when to think and how much.

Here it is in Python with Claude Opus 4.8, a model that thinks only when the request sets `thinking`:

```python
import anthropic

response = anthropic.Anthropic().messages.create(
    model="claude-opus-4-8",
    max_tokens=16000,
    thinking={"type": "adaptive"},
    messages=[{"role": "user", "content": "Plan a no-downtime move of a 2 TB orders table."}],
)
```

Not every model has this mode. Claude Haiku 4.5, for example, supports only manual extended thinking, the legacy mechanism.